`settings.enabled`, `settings.environment_id`, `settings.guest_policy` and `settings.model` share one resolution rule in the Anthropic Terraform provider's `anthropic_beta_claude_tag_slack_workspace` data source: the nearest settings level that sets the value decides it. `enabled` is a Boolean saying whether Claude is on. The other three cover the session environment, the behavior around Slack guests and the model in use.

```hcl
output "claude_on" {
  value = data.anthropic_beta_claude_tag_slack_workspace.main.settings.enabled
}
```